A product lawyer finishes reviewing an upcoming launch. Nearly every item fits in one table row, but one new feature raises a question that a single line cannot settle, and she needs a document that examines it properly.

The `feature-risk-assessment` skill covers this case. It belongs to the Product Counsel plugin (`product-legal`) in Anthropic's `claude-for-legal` GitHub repository. When the plugin's launch review turns up something that needs more than a line item, the skill produces a deeper, standalone risk assessment of that single feature or product area. The analysis follows four questions: what could go wrong, how likely it is, how bad it would be, and what mitigates it.

As with every output of the plugin, the assessment is a draft for attorney review and not a legal conclusion. She reviews it, verifies it and decides.